`EnforcedSpendLimitReachedError`, `RateLimitError`, `APIConnectionError` and `APIStatusError` are four exception classes in the Claude API Python SDK. They catch, in turn, one error code, any other 429, an error with no response, and every other error response. Placed in that narrow-to-broad order around `client.messages.create(...)`, they form the pattern for catching errors by kind, which needs the latest SDK version:

```python
client = anthropic.Anthropic()

try:
    client.messages.create(
        model="claude-opus-5-6",
        max_tokens=1024,
        messages=[{"role": "user", "content": "Hello, Claude"}],
    )
except anthropic.EnforcedSpendLimitReachedError as e:
    print("Monthly spend cap reached:", e.api_message)
except anthropic.RateLimitError as e:
    print("Rate limited. Request ID:", e.request_id)
except anthropic.APIConnectionError:
    print("Connection failed")
except anthropic.APIStatusError as e:
    print(e.status_code)
```